**What comes in the Cowork Memory plugin?**

Seven skills and one hook. The Claude marketplace listing for Cowork Memory names these skills:

- `cowork-mem` provides persistent memory across Cowork sessions.
- `do` executes a task using memory for context.
- `knowledge-agent` answers questions from accumulated project memory.
- `make-plan` creates a work plan from past-session context.
- `mem-search` searches persistent memory by keyword or semantic (TF-IDF) search.
- `smart-explore` explores a project or codebase using memory as a guide.
- `timeline-report` generates a chronological report across sessions.

The single hook is `PostToolUse`, which runs after a tool call.